Someone at a flower-delivery service retyped a credential from a screen into the team vault, and the Claude activity export has never once signed in. The developer asks an administrator to look the value up again.

That lookup is not possible. For a key used with the Compliance API, the full secret appears a single time, when the key is created. The response the export receives is a 401 `authentication_error`:

```text
API key is invalid.
```

It means that the value sent matches no usable key, which can happen when the secret was cut short or changed while being stored. The developer should first compare what the client actually sends with the stored secret, since a difference there shows a fault between vault and request. If both match and the stored copy itself is wrong, the fix is to create a new key and switch the export to it.